How does a C# client learn that a Claude Managed Agents (beta) session has given up after a problem? It learns from a status event, either idle or terminated, that arrives later on the stream. A loop that quits at the first report of trouble never sees it. Keep reading, therefore, when `e.Value` is a `BetaManagedAgentsSessionErrorEvent`, and record its type from `Error.Type.Raw()`.

```csharp
// Cases of switch (e.Value); done controls the loop.
case BetaManagedAgentsSessionErrorEvent error:
    Console.Error.WriteLine(error.Error.Type.Raw()); // done is left unchanged
    break;
case BetaManagedAgentsSessionStatusTerminatedEvent:
    done = true;
    break;
```